An IT contractor looks after a manufacturer where engineering and finance each have their own policy. The client wants every inactive session preserved past mid-December, and he asks which values to change and where.

The client runs Claude Desktop on a third-party cloud with Suspend session deletion (`sessionRetentionHold`), which stops working at 12 pm PT on December 17, 2026. The first step is to set all three retention periods to 3,650 days:

- `chatSessionRetentionDays`
- `coworkSessionRetentionDays`
- `codeSessionRetentionDays`

He makes the change in the configuration that sets them, and also in each per-group policy that sets any of them, so he checks both the engineering and finance policies. This matters because version 4.16336.0 and later ignore the hold from the deadline on, and the retention periods apply. Removing `sessionRetentionHold` comes afterward, once devices have the new periods.